A custom MCP tunnel image for Claude Enterprise that trusts your forward proxy's CA starts from a published digest that you already verified. Every build gets a fresh tag, and the platform matches your nodes or host. From the directory containing the certificate and a Dockerfile that uses `FROM ${IMAGE}`, build and push with Docker. This example covers `tunnel-client`, and `tunnel-gateway` follows the same pattern with its own name and digest:

```bash
docker build --platform linux/amd64 --build-arg IMAGE=us-docker.pkg.dev/anthropic-public-registry/images/tunnel-client@<client-digest> \
  -t registry.example.corp/tunnel-client:<chart-version>-1 . &&
  docker push registry.example.corp/tunnel-client:<chart-version>-1
```